Execution planning is a capability of the Craft.io integration for Claude, listed on Craft.io's page in the Claude marketplace. It covers three activities in the Craft.io product management platform. The first is building data-driven roadmaps, the second is planning sprints against team capacity, and the third is mapping dependencies between items.